**`ZOOM_MCP_ACCESS_TOKEN` and `ZOOM_DOCS_MCP_ACCESS_TOKEN`**

`ZOOM_MCP_ACCESS_TOKEN` and `ZOOM_DOCS_MCP_ACCESS_TOKEN` are the environment variables through which the Zoom plugin's bundled MCP (Model Context Protocol) connectors get their tokens. The first serves the main Zoom MCP connector, and the second serves the dedicated Zoom Docs MCP connector.

```bash
export ZOOM_MCP_ACCESS_TOKEN="YOUR_ACCESS_TOKEN"
export ZOOM_DOCS_MCP_ACCESS_TOKEN="YOUR_DOCS_ACCESS_TOKEN"
```

Once they are exported, the user restarts Claude Code or re-enables the plugin so that the bundled MCP server restarts with the token.